Kenji's Rust chatbot for a bike repair shop passes five loose variables between functions, and he has lost track of which state must live for the whole program. He wants one place for everything needed to talk to both Claude and a tool server.

The Rust tutorial for a Model Context Protocol (MCP) client, built on the `rmcp` SDK, gathers four things in an `MCPClient` struct:

```rust
struct MCPClient {
    http: reqwest::Client,
    session: Option<RunningService<RoleClient, ClientConfig>>,
    tools: Vec<ToolDefinition>,
    output_schemas: HashMap<String, Validator>,
}
```

`http` sends requests to Anthropic's Messages API. `session` is the active MCP session and is `None` until a server is connected. `tools` holds the server's tools in Messages API form. `output_schemas` maps a tool name to a compiled `jsonschema::Validator`, with one entry for each tool that declares an `outputSchema`, the schema for its structured results.